**Reading a reply that doesn't start with a curly brace**

Hanna, a frontend developer, asked her local dice server for its tool list and expected plain JSON. The reply begins with `event: message`, and she wonders whether something broke.

Nothing broke. Her program is an MCP server, which offers Claude callable tools, written in JavaScript with the MCP TypeScript SDK over Streamable HTTP. It answers a `tools/list` request with one server-sent event. The JSON-RPC result sits on the `data` line, and `inputSchema` is shortened to `...` here:

```text
event: message
data: {"result":{"tools":[{"name":"roll_dice","title":"Roll dice","description":"Roll `count` dice with `sides` sides each. Returns each roll and the total.","inputSchema":{...},"execution":{"taskSupport":"forbidden"}}]},"jsonrpc":"2.0","id":2}
```

The `tools` array lists each tool's `name`, `title`, `description` and `inputSchema`. Hanna can compare these with what she wrote when she registered `roll_dice`. The description deserves attention, because Claude decides when to call a tool from it.